**What a protocol workflow keeps and throws away**

No more than the top 5-10 results survive each step, along with identifiers and key facts like NCT numbers and endpoint types and a rationale limited to 2-3 sentences. FDA guidance is retained only as excerpts and citations, never as full text. Search results ranked lower are thrown away, and so is the raw output of MCP server queries once analysis is done. This aggressive summarization is the data minimization strategy of the clinical-trial-protocol skill in Anthropic's anthropics/healthcare repository on GitHub.